`UnmarshalJSON` makes stored request JSON readable as struct fields, and `param.SetJSON` (v1.20.0 or later) attaches the raw bytes. In the Anthropic Go SDK, both calls are used to rebuild parameters from a database, middleware or a previous request without loss. For `MessageNewParams`, the attached JSON is sent in place of the body fields, even after you change one. A value that is itself a union, like a single `MessageParam` or `ToolUnionParam`, skips `UnmarshalJSON`, since a filled variant would be sent instead of the raw JSON.

```go
if err := params.UnmarshalJSON(b); err != nil {
	panic(err)
}
param.SetJSON(b, &params)
```